**How does billing work when Fable 5 blocks and I fall back?**

*I assumed blocked requests are always free and that the retry on Opus 4.8 pays to cache my long prompt all over again. Correct?*

Both assumptions need adjusting. Some Claude Fable 5 requests that are blocked before any output are billed. On the retry, a cached prompt prefix carried over to the fallback request is charged at the reduced cache-read rate instead of as a new cache write.

That lower rate has a condition if you aren't using server-side fallback, the feature in which the API runs the retry itself. In that case it requires a fallback credit token, which comes back in the blocked response's `stop_details`. The Anthropic SDK's fallback middleware redeems the token for you.